`morning-plant-pulse`, the overnight reporting skill in the Claude for Manufacturing plugin, has a fallback for runs that cannot publish the Operations Command Center dashboard. Claude saves the page as `pulse-output/operations-<site>-<day>.html` and reports "The dashboard was not updated: [reason]." The page goes into the reply itself only when no file can be written.